An IT administrator at a US accounting practice must tell the partners what it will cost to move five heavy users to the higher seat type halfway through January. The firm pays monthly, and its billing cycle began on January 1.

On a monthly Claude Team plan, a seat upgrade is prorated, meaning that it is charged only for the days left in the cycle. Anthropic's worked example upgrades five Standard seats to Premium seats on January 15, with 16 days remaining in January:

```
($100 × 5 seats × 16 days) ÷ 31 days in January = $258.06
```

The payment method is charged $258.06 on January 15, the day of the upgrade. The administrator should tell the partners that this figure excludes taxes and relies on monthly prices that are subject to change.